"No silent supplement" is a rule in the saas-msa-review skill of Anthropic's commercial-legal plugin. It applies when a query to the configured legal research tool, Westlaw or a firm platform, returns few or no results for a statutory override that might bear on the deal, such as an auto-renewal statute, a data-portability mandate or a consumer-protection rule. Claude is told to report what was found and stop, and not to fill the gap from web search or model knowledge without asking. A lawyer decides whether to accept lower-confidence sources.